**Q:** Per-customer usage in the Claude Console: 28 days only, or can I look back a quarter?

**A:** You can go back 90 days, one profile at a time. With Claude Platform OAuth linked billing (beta), each customer is represented by a user profile, and the User profiles page at platform.claude.com/customers/user-profiles shows three figures per profile: **Requests**, **Tokens** and **Your spend**. That list covers the last 28 days. Click an individual profile and you can view its usage over the last 7, 28 or 90 days. If you only want to know which customers are linked to a particular OAuth app, that app's **Overview** tab lists them too.